**Before I design a per-session cost dashboard for Claude Managed Agents: we're on Claude Platform on AWS. Any breakdowns I can't get there?**

Yes, and sessions are among them. The Usage and Cost Analytics API (beta) offers both its usage and cost endpoints on Claude Platform on AWS, but seven dimensions, the attributes that results are broken down by, are `null` on every row there:

- The Claude Managed Agents dimensions: `agent_id`, `environment_id`, `deployment_id`, and `session_id`
- `user_profile_id`
- `claude_tag_category` and `claude_tag_user_id`

Because `session_id` never holds a value on that platform, this API can't attribute usage or cost to individual Managed Agents sessions there. The same applies to agents, environments, and deployments.